**`resumption_token_check_unavailable` is a 529**

`resumption_token_check_unavailable` is an error code in Resumable Messages, a beta feature of Claude Platform. It shares the `resumption_` prefix with the feature's 400 codes but arrives on a 529 error. The fix is to send the resuming request (the request that carries the resumption token) again without changing the token. Ordinary retry effects apply: the API bills the retry if it serves it, and server tools can run again.